An international expansion project needs a record that lasts after the initial planning session. In the employment-legal plugin from Anthropic's claude-for-legal repository, that record is a per-country tracker saved as `~/.claude/plugins/config/claude-for-legal/employment-legal/expansion-[slug].yaml`, with `[slug]` filled in for the country. It sits in the same directory as the plugin's `CLAUDE.md` configuration. Creating this file is the final instruction that the `expansion-kickoff` skill gives Claude, carried out once the workflow is complete.